AWS CardDemo (COBOL, CICS, JCL) was one trial codebase for Anthropic's code-modernization plugin for Claude Code, which set out to rewrite it in Java one job at a time. The plugin produced 35 business rules (8 critical) and a five-phase plan, then rewrote the monthly interest job in Java 21, ending with 213 tests. Five independent checks against the locally built COBOL program each found something the tests had missed, including a blank field that halted the job, a non-numeric account key and a negative zero. The last check tried fifteen more inputs with malformed records, found seven more differences, and ended NOT PROVEN.